`ZOOM_APP_REDIRECT_URI` is a required `.env` key for a Zoom App, and it holds the OAuth callback URL. The Zoom Apps SDK environment variables reference in the partner-built Zoom plugin, published in Anthropic's knowledge-work-plugins GitHub repository, gives the place to find its value as Zoom Marketplace -> your Zoom App -> OAuth allow list / redirect settings. That is a different location from App Credentials, where the client ID and client secret are found.